**Effort level as the thinking control on Claude Fable 5.2**

The effort level controls how deeply Claude Fable 5.2 thinks, and lowering it is the way to get less thinking. Prompt wording is not a substitute. Claude Fable 5.1 usually obeys a line like "answer directly without deliberating," but in Anthropic's testing such a line didn't stop Claude Fable 5.2 from thinking at `medium` effort and above. Delete these lines from prompts that you carry over.